A paralegal at a manufacturing company compares two witness-questioning outlines, one made on her setup and one made on the general counsel's, and wonders whether the banner on the first line is supposed to be identical.

It need not be. In Step 4 of the `/deposition-prep` skill, part of the litigation-legal plugin in Anthropic's claude-for-legal GitHub repository, Claude writes the deposition outline from a markdown template. The template has no fixed banner text. It opens with a placeholder for a work-product header:

```markdown
[WORK-PRODUCT HEADER — per plugin config ## Outputs — differs by role; see `## Who's using this`]

# Deposition Outline: [Witness Name]
```

The header's wording comes from the `## Outputs` section of the plugin config, and it differs by the user's role. To understand the header on her own outline, she can read `## Outputs` and `## Who's using this`.